**Q: I'm new to Confluence automation and want a script to add a page under an existing one. What do I send?**

Send `POST /api/v2/pages` to the Confluence Cloud v2 API. The `confluence-api` skill reference in Anthropic's `claude-tag-plugins` repository gives the body's fields in this shorthand:

```
{"spaceId","status":"current"|"draft","title","parentId","body":{"representation","value"}}
```

`status` is either `current` or `draft`. Inside `body`, `representation` names the content format and `value` holds the content. Two details need care. First, `spaceId` and `parentId` are numeric strings, meaning digits sent as quoted JSON strings. Second, the title must be unique within the space, so choose one that no other page in that space already has.